The event type `cmek_preserve` belongs to Access Transparency, the Claude Platform feature that makes Anthropic's handling of your data visible through the Compliance API. One such event lands in your organization's Compliance API Activity Feed each time Anthropic keeps specific content beyond the standard retention window. Preservation of this kind is rare. A typical trigger is a safety review that confirms severely harmful content, which then has to be retained for an investigation still in progress. The event makes the preservation a logged action that you, the customer, can see.